Hannah is a data analyst working through the Claude Academy course "Building with the Claude API" on her lunch breaks. She opens the API keys page in the Claude Console, clicks Create key, and instead of the form she expected, she gets a question about where her code runs.

This question can come up before the key dialog, though not everyone meets it. For this course, the answer to pick is Somewhere else. Hannah selects it and moves on to the dialog, where she names the key 'Anthropic Course', sets an expiry such as 30 days, keeps her own account as the linked account, and chooses Default workspace as the scope, filling in whichever of those fields the Console shows her.